**Q: I thought that anything Claude-related on a big cloud was run by that cloud provider. Does Anthropic operate any of these itself?**

Yes, three of them. Claude Platform on AWS, Claude Models on Google Cloud (Anthropic managed), and Claude in Microsoft Foundry are Anthropic-operated cloud platforms, and each is billed through a marketplace.

The arrangement you had in mind describes partner-operated platforms, where the cloud provider invoices you. Amazon Bedrock is one of those, as is Claude Models on Google Cloud (Google managed).

Watch the names, because one cloud can have both kinds. On AWS, Claude Platform on AWS is operated by Anthropic, while Amazon Bedrock is operated by the partner.